**Retrieve phase: where Claude gets financial data**

Retrieve is the first of three phases (Retrieve, Analyze, Create) in a financial analysis workflow with Claude. During it, Claude pulls data from integrated sources, including Daloopa for SEC filings and fundamentals and S&P Global for comprehensive market data. The phase establishes the factual foundation for the rest of the analysis. One caveat applies to access: using a provider's data may require a separate subscription or API key from that provider.